**Where to keep data that must never get out**

Data that must never leave an agent's sandbox should not go into the sandbox at all. Anything the agent has permission to read can still surface in the reply it writes or in the output of a tool it calls. This holds in the Claude Managed Agents beta even with the security settings applied, since those settings, such as a small tool set and limited networking, bring the risk down without eliminating it.